**Questions and answers: measuring downtime with the breakdown-diagnosis skill**

These answers describe the instructions that the breakdown-diagnosis skill in Anthropic's Claude for Manufacturing plugin gives Claude.

*Can it show which machines lose the most time?*
Yes. Step 9 is a batch mode that looks across every asset instead of at one incident. Its bad actor ranking orders assets by total downtime minutes and also by how often they fail. The details are in `reference/bad-actor-mode.md`.

*How is a stoppage recorded while the machine is still down?*
The downtime record gives an ongoing outage a null duration rather than zero. The record follows `shared/contracts/downtime-record.md`, keeps its `safety_flagged` field, and is consumed untransformed by the `daily-production-report` skill, which handles adding the diagnosis to the next production report's downtime log.

*Will Claude estimate a cost when the plant has no hourly rate on file?*
No. It says that the rate is missing from both routes, names `MFG_DOWNTIME_COST_PER_HOUR` and the plant profile ("update our downtime cost"), and gives the downtime in minutes and hours. Typical figures, ranges and examples of what not to use are all excluded, since, in the skill's words, "A benchmark named in order to reject it is still the number that gets used."

*Does a machine need sensors to be diagnosed?*
It does not. According to the skill, most assets are not instrumented, so a run without sensor data is the normal one. Claude works from history, notes, photos and the manual, and states plainly that sensor evidence was unavailable.

*What if the sensor export covers the wrong period?*
Claude says that the export does not cover the failure window and draws no conclusions from adjacent data.